A bookkeeper planning to write to twenty dental practices assumes that putting each practice's name and town into the same email counts as a personal touch. The Slop Test, a reference file of the outreach-composer skill in Anthropic's small-business plugin, disagrees. Claude is told to run every draft through it before showing the draft to the owner, and its second fast check asks, "Could this go to a different company with two words changed?"

If the answer is yes, the file says the message is a template with a merge field, not personalization, and it adds that "The prospect has received forty of these this month." The file's guidance on openers points to the alternative: begin with the specific reason for writing, such as a permit filing, a mutual customer or the thing that happened.